A data engineer named Lucía routes Claude Code's requests through her company's gateway, set with `ANTHROPIC_BASE_URL`. Yesterday's task in the pipeline repository had stopped, so she woke it with `claude attach` while sitting in a different directory. Now its requests fail and it shows `No LLM gateway`.

The message means this background session, one of the unattended conversations managed in Claude Code's agent view (research preview), never received her gateway `ANTHROPIC_BASE_URL`. Claude Code withheld it because the session was dispatched, woken, or restarted from a directory other than the folder the message names. Dispatching into a repository with `@<repo>` is another way to trigger it.

Which fix applies depends on where the gateway is set: exported in her terminal, or configured in a project's settings. Both fixes finish by restarting the session with `claude respawn <id>`.